While a user is away, an application can prevent its cached prefix on the Claude API from lapsing by sending its last request once more and asking for no output. Four things must be right. The replay sets `max_tokens` to 0. It leaves out `stream`, because streaming is unavailable when `max_tokens` is 0. It alters no byte of the prefix. It repeats the original headers, including `anthropic-beta`, without which any beta-gated fields in the body are rejected. A call built this way is the keep-alive, or pre-warming, request for the 5-minute prompt cache.